**Design note: a reporting agent on Claude Platform**

*Goal.* The agent takes a sales spreadsheet, analyzes it, looks up product details through the team's own tools, and reads a few figures from a desktop application. This note maps each need to a Claude Platform feature.

*Analysis.* The code execution tool is the choice for running the calculations. File upload, which the tool supports, covers the spreadsheet. The tool also allows container reuse, so the design should decide whether follow-up requests reuse the earlier container.

*Lookups.* The product lookups are candidates for programmatic tool calling (PTC), in which tools are invoked from code within an executed script. The team should evaluate whether PTC pays off for this workload before committing.

*Reporting conventions.* These will be packaged as an Agent Skill. A skill is organized as a folder, with a `SKILL.md` file written in the defined format.

```text
sales-report/
  SKILL.md
```

API work on skills goes through the Skills API at `/v1/skills`. An older prototype refers to `skills-2025-10-02`, and the documented migration steps from that identifier apply to it.

*Desktop application.* Computer use will be built on the toolset version `computer_toolset_20260801`. The implementation plan needs entries for its configs, its member tools and its batch actions, and for the `toolset_name` that appears on results.

*Open items.* The team still has to settle the container reuse policy, the PTC evaluation and an owner for the prototype's migration.